For a developer who wants to spend less on Messages API requests that rely heavily on tools, Claude Academy has a lesson dedicated to that concern. It appears under the heading "Costs of tool-heavy requests" in the course "Tool use with the Messages API", and its title is "Cut the cost of tool-heavy workflows".